**How to Act on a Low Retail AI Readiness Score**

A total of 8-15 points on the eight-dimension readiness matrix in Anthropic's Enterprise AI Transformation Guide for Retail is called Building Readiness. The guide prescribes an order for this band: sponsorship and unified data come first, and one pilot follows.

1. **Secure executive sponsorship.** The matrix's executive commitment row shows the range. Treating AI as an IT project scores 1-2. An interested CEO who faces competing priorities scores 3-4. A CEO who champions AI under a multi-year commitment scores 5-6.

2. **Unify customer data.** The customer data infrastructure row starts with data fragmented across point-of-sale (POS), e-commerce and loyalty systems, with no unified view (1-2). The next level has a customer data platform (CDP) implemented, with basic segmentation (3-4). The top level is real-time unified profiles with automated privacy controls (5-6). A separate row, omnichannel integration, moves from channels that operate independently, to shared inventory visibility with some data flows, to a seamless customer experience across all touchpoints.

3. **Launch a single controlled pilot.** At this band the guide recommends one pilot, begun after the first two steps.

The advice at the opposite end of the scale is much broader. A retailer with 32-48 points has High Readiness, and the guide tells it to launch a comprehensive transformation, running pilots in parallel across customer experience, merchandising and operations.